So that the shape of the class period is visible before any detail, an ELA plan opens with a one-line arc listing the phases and their minutes. The same opening part gives the anchor text by title, genre and Lexile if known, or with a [suggested] flag, and lists materials in plain terms such as "Picture cards, 18". A `special` callout there holds the only word-for-word quotation of the standard, which is otherwise cited by code and a short gist. Anthropic's `k12-lesson-plan-creation` skill calls this part "At a glance."